**`agent_with_overrides` versus `sessions.update()`: when do I reach for which?**

Decide by the field you need to change in Claude Managed Agents.

- `model`, `system` and `skills` can differ from the agent's values only through `agent_with_overrides`, the form of the `agent` parameter that you pass when creating the session. After creation they stay as they are.
- `tools` and `mcp_servers` can be overridden at creation too, and they can also be changed later with `sessions.update()`, provided that the session is `idle`.

Both methods affect a single session and create no agent version. Neither one merges, so a supplied value replaces the old one in full. A create-time override in Python looks like this:

```python
session = client.beta.sessions.create(
    agent={
        "type": "agent_with_overrides",
        "id": agent.id,
        "model": "claude-opus-5-6",
    },
    environment_id=environment_id,
)
```